"Join fails with token/auth error" is the first entry in the iOS troubleshooting guide of the Zoom plugin's Video SDK skill, found in Anthropic's knowledge-work-plugins repository. For a Zoom Video SDK iOS app that cannot join because of such an error, the entry gives two checks. The first is to validate three things: the token's issuer, the token's expiry and the Video SDK key pairing. The second is to ensure that the backend and the app use the same environment/project credentials.